**Scrolling the screen without PageUp or PageDown**

Scrolling with Claude's computer toolset in the beta Messages API is not meant to be done with the PageUp or PageDown keys; the tool description explicitly says not to use them for that. A dedicated action handles it, operating either at a chosen (x, y) pixel coordinate or, with no `coordinate` supplied, wherever the cursor currently is. That action is `scroll`, and `BetaComputerScrollInput` is the type of its input. Here the coordinate is left out:

```json
{
  "scroll_amount": 5,
  "scroll_direction": "up"
}
```